A Rust program that reaches a model such as `us.anthropic.claude-opus-4-6-v1` on Amazon Bedrock with a bearer token configures the token, the region and the API version header on its client. The header is needed because the model is numbered 4.6 or lower, and `.default_header("anthropic-version", "bedrock-2023-05-31")` supplies it. In the Anthropic Rust SDK, the token is wrapped in `bedrock::Auth::ApiKey`, and all three settings go on `bedrock::ClientBuilder`.

```rust
let client = bedrock::ClientBuilder::from_env()
    .auth(bedrock::Auth::ApiKey("your-bearer-token".into()))
    .region("us-west-2")
    .default_header("anthropic-version", "bedrock-2023-05-31")
    .build()?;
```